An online grocer launched a home-made shopping assistant last year, and it serves customers daily. The team has since found Claude for commerce, Anthropic's open-source blueprint for shopping and merchant agents, and would like to borrow some of its design without throwing away a working product.

The blueprint's Claude Code plugin has a command meant for an agent you already run:

```
/review-commerce-agent
```

It maps the existing agent, compares it with the reference, and converts the parts you pick. The reference is the cloned repository from github.com/anthropics/commerce-agents, which the plugin reads.

The grocer's developers install the plugin following the repository README, run the command on their assistant, read the comparison, and choose which parts to convert. This differs from `/scaffold-commerce-agent`, which interviews you about your stack and scaffolds a new agent on the reference packages.